**I've been going back and forth on expiry for my Zoom Meeting SDK tokens. What timestamps should I actually set?**

Make the tokens short-lived. That is the recommendation, given for security, in the Meeting SDK authorization reference of the Zoom plugin in Anthropic's knowledge-work-plugins repository. It sets `iat`, the issued-at timestamp, 2 hours (7200 seconds) in the past, and `exp`, the expiration timestamp, 10 seconds from now:

```javascript
const iat = Math.floor(Date.now() / 1000) - 7200; // 2 hours in the past
const exp = Math.floor(Date.now() / 1000) + 10;   // 10 seconds from now
```

The third time claim in the JWT (JSON Web Token), `tokenExp`, is the token expiration timestamp. It gets the same value as `exp`, written in the payload as `tokenExp: exp`.